Two requests from a pharmacy chain's drug-interaction lookup tool look identical to its developer, yet the second one did not reuse the stored prompt as she expected. She has spent an afternoon printing both payloads and comparing them by eye, with no answer.

The Claude API has a feature for this question: cache diagnostics, which is how a developer finds out why a request missed the prompt cache. It replaces her guesswork with a documented procedure. That procedure, and any beta header that cache diagnostics needs, are described at `https://platform.claude.com/docs/en/build-with-claude/cache-diagnostics.md`. She should read the beta header information before changing her request code. Because Claude Platform docs URLs ending in `.md` return Markdown, the page can be pulled straight into a terminal:

```bash
curl https://platform.claude.com/docs/en/build-with-claude/cache-diagnostics.md
```